Operating costs came in above plan, and an FP&A analyst has been asked to show which pieces account for the gap. His usual method is to build the bridge by hand and then write a paragraph for each step. The `/variance-analysis` skill in the Finance plugin for Claude Cowork is made for this. It decomposes financial variances into their drivers and supplies narrative explanations along with waterfall analysis.

He doesn't need to teach it the basics first, because the skill already knows how to compare periods and how to structure commentary. After adding the Finance plugin, he points Cowork at the folder holding his actuals, prior period and budget files and runs `/variance-analysis`. If his admin manages plugins and Finance isn't available yet, a plain prompt in Cowork can still draft the commentary.